`permission rules a command line cannot carry intact` and `added directories a command line cannot carry intact` are two reasons that Claude Code can list when `/tui` refuses to switch renderers. Both mean that a permission update added a rule or a directory path mid-session, and the restarted process's command line can't carry its text as the same value. Claude Code changes nothing; run `/tui` in a session started without those restrictions.